**An orchestrator status code that follows poll success**

An HTTP readiness probe needs a status code that changes when polls fail. In Claude Code self-hosted environments, a public beta for Team and Enterprise plans, the `/healthz` endpoint of the orchestrator (the optional process that starts runners as sessions queue) doesn't provide one, since it answers `200` for any live process. From Claude Code v2.1.341, a different endpoint gives `200` after a successful latest poll and `503` in every other case: `GET /readyz`.